**The `Anthropic-Worker-ID` header**

`Anthropic-Worker-ID` carries the ID of a custom self-hosted worker for Claude Managed Agents (beta) on Claude Models on Google Cloud (Anthropic managed). Choose an ID that no other worker uses, and send that same value every time the worker polls for work. The connection check, which confirms that the environment's `workers_polling` stat is at least 1, counts only workers that include this header.